An operations bot at a freight brokerage drives an old desktop program through screenshots and clicks, using the Claude API's computer use toolset. The tool list never changes between requests, and the developer wants it reused from the cache. His first attempt put the marker under the `screenshot` member in `configs`, and the request was rejected.

The `cache_control` property sets a prompt-cache breakpoint at a tool definition, and it is available on all tools. For `computer_toolset_20260801` and `browser_toolset_20260801`, where one entry declares a fixed set of member tools, it belongs on the toolset entry itself. A member's value in `configs` accepts only `enabled` and `defer_loading`.

```json
{
  "type": "computer_toolset_20260801",
  "cache_control": { "type": "ephemeral" }
}
```

One limit applies: if the toolset's members are deferred with `defer_loading`, leave `cache_control` off the entry and set the breakpoint on a non-deferred tool.